Darius, a site reliability engineer at a game studio, has been handed an AWS access key, a secret key, a session token and a workspace ID for Claude Platform on AWS. He wants a harmless first request that measures a prompt and generates nothing. Claude's beta count_tokens endpoint suits this, as it returns a token total without creating a Message.

```bash
curl https://aws-external-anthropic.$AWS_REGION.api.aws/v1/messages/count_tokens \
    -H 'Content-Type: application/json' \
    -H 'anthropic-version: 2026-10-21' \
    --aws-sigv4 "aws:amz:$AWS_REGION:aws-external-anthropic" \
    --user "$AWS_ACCESS_KEY_ID:$AWS_SECRET_ACCESS_KEY" \
    -H "x-amz-security-token: $AWS_SESSION_TOKEN" \
    -H "anthropic-workspace-id: $ANTHROPIC_AWS_WORKSPACE_ID" \
    -d '{"model": "claude-opus-5-5",
         "messages": [{"role": "user", "content": "Hello, world"}]}'
```

Each item he was given has a place. The key pair goes in `--user`, and curl signs with AWS SigV4 under the service name `aws-external-anthropic`. The session token travels in `x-amz-security-token`, and the workspace ID goes in `anthropic-workspace-id`.